**Q: Every time I open Claude Code I paste in my git status and my TODO list. Is there a way to have that loaded for me automatically?**

Yes. Use a SessionStart hook, a shell command that Claude Code runs automatically when a new session starts or an existing one resumes. Anything the command writes to stdout becomes conversation context, so Claude begins with that information already loaded. This configuration supplies the current git status and the TODO file at the start of every session:

```json
{
  "hooks": {
    "SessionStart": [
      {
        "hooks": [
          {
            "type": "command",
            "command": "git status --short && echo '---' && cat TODO.md"
          }
        ]
      }
    ]
  }
}
```

The same hook suits feeding Claude your current git branch and recent commits, loading a sprint backlog, or injecting environment-specific configuration details.